**Q: Won't a new session still have some idea of what my agent researched last time, even if the memory directory is empty?**

No. A new session starts with an empty context window, and an empty `/memories` directory gives the Claude API memory tool (`memory_20250818`) nothing to return. The Claude Cookbook's context engineering demo recorded this case. Session 1 had already read reviews of C. elegans, mouse, killifish and yeast. Session 2, asked for a synthesis of eight organisms with an empty memory directory, had to search again and read all eight review documents, including those four. It finished after 9 turns with a peak context of 333,977 tokens. Compaction and tool-result clearing don't fill this gap, because both operate on the current context.